**Q: When I pull transcripts and chat from Zoom in real time, what shape does the data arrive in, and what is each one good for?**

With Zoom Realtime Media Streams (RTMS), both transcripts and chat arrive as JSON text. They are separate media types, though, and the `zoom-rtms` skill in the partner-built Zoom plugin for Claude gives each its own use cases. For transcripts it names meeting notes, search, and compliance. For chat it names archiving and sentiment analysis. An app that writes up notes from a meeting would therefore draw on the transcript data, while one that archives meeting messages would use the chat data.